**Can I reuse one session for all the break-it-on-purpose Keycloak tests with self-hosted Claude Managed Agents? Starting a fresh one each time feels slow.**

No. Each call needs a new session and a vault credential with every scope. That applies to the call made while the realm is deliberately misconfigured and to the call made after you restore it.

Every negative test of a realm that accepts the deployment's workload authorization grants has the same shape. Make the configuration change in Keycloak, have the test agent call a tool, and undo the change. After each undo, the same call must work. The test agent is an agent whose Keycloak user has the role of every scope, and that user must be deleted after testing.